**Q: Why would Claude Code tell me "Transcript saving is off"? I assumed transcripts were always saved.**

They aren't always. Claude Code turns transcript saving off in these two situations, and the text after the dash tells you which one applies:

- `Transcript saving is off — CLAUDE_CODE_SKIP_PROMPT_HISTORY is set` appears when the `CLAUDE_CODE_SKIP_PROMPT_HISTORY` variable is set.
- `Transcript saving is off — inherited CLAUDE_CODE_CHILD_SESSION marker` appears when the session inherited a `CLAUDE_CODE_CHILD_SESSION` marker.

Both are session saving warnings. They differ from `Transcript writes are failing (...)`, a separate warning in the same group that reports failed writes. With the two "saving is off" messages, the named variable or marker is the reason.